**If I turn thinking off on Claude Haiku 5.5, I can edit old messages freely, since there's nothing left to check. Correct?**

Not quite. Setting `thinking: {"type": "disabled"}` on Claude Haiku 5.5 doesn't exempt the `thinking` blocks already in your history. The Claude API's preserved-thinking prefix check, which confirms that the conversation before each block is unchanged, still covers them. An edited history sent with thinking disabled and only the beta header was observed to list `thinking_mismatch_allowed`.

You also can't fall back on `drop_block`, because `block_binding` with disabled thinking is a 400 on this model. Two remedies remain: keep the history append-only, or strip the thinking blocks from the edited turn onward.